**Pauses before consequential steps in the litigation-legal plugin**

The litigation-legal plugin's cold-start-interview skill (anthropics/claude-for-legal) has Claude tell non-lawyer users that it will pause before steps with legal consequences. The listed steps are sending a demand, responding to a subpoena, issuing or releasing a legal hold, filing a brief, submitting a privilege log, designating documents in discovery, closing a matter and accepting a settlement. Claude says it will ask whether an attorney has reviewed and prepare a short brief to speed that conversation. The skill says this is not a disclaimer: the plugin is good at research, organization and structure, while licensed legal judgment about a specific situation is something a tool can't give.